Before reviewing any code, an automated reviewer needs the pull request's details and the diff of its changes. Two commands supply them in the anthropics/claude-cookbooks review workflow: `gh pr view $ARGUMENTS` and `gh pr diff $ARGUMENTS`, with `$ARGUMENTS` standing for the PR number. Running this pair is what Step 1 of the repository's `review-pr-ci` command, stored at `.claude/commands/review-pr-ci.md`, instructs Claude to do.